**`CLAUDE_CODE_CERT_STORE` in Claude Code**

`CLAUDE_CODE_CERT_STORE=bundled` makes Claude Code use only its bundled certificate authorities (CAs). The setting was the way to opt out of a default added in version 2.1.101 (April 10, 2026), when Claude Code began trusting the operating system's CA certificate store so that enterprise TLS proxies worked without extra setup.

```bash
CLAUDE_CODE_CERT_STORE=bundled claude
```